**Verify role can't be assumed: what to check first**

Question: Brand-new S3 bucket. First message begins "Anthropic could not assume the verify role". I suspect an AWS organization policy. Start there?

Answer: That policy is the last of three checks. When activating Amazon S3 External Storage (customer-owned storage for Enterprise Frontier Safeguards, in beta) through the Admin API, go in this order:

1. Look at your IAM role names. A new bucket whose roles have fixed names, such as `anthropic-efs-ingest`, fails this check. In that case, delete this External Storage, register a new bucket name, and use Anthropic's setup file.
2. If the names aren't the cause, confirm that you created your setup from Anthropic's setup file.
3. Then check whether an AWS organization policy is blocking Anthropic.